The shift planner at a bakery has a nephew writing a bot that offers choices in chat. The choices appear, but he does not know how to tell which one a baker pressed. The Zoom Team Chat chatbot example, part of the Zoom plugin in `anthropics/knowledge-work-plugins`, handles this through the `interactive_message_actions` event, which Zoom sends for a button click.

Its payload carries `actionItem`, `toJid`, `accountId` and `userName`. The pressed button is identified by `actionItem.value`, so the handler switches on that field to choose a reply. An unrecognized value gets an "Unknown action" message that repeats the value.

```javascript
const { actionItem, toJid, accountId, userName } = payload;

switch (actionItem.value) {
  case 'option_a':
    await sendTextMessage(toJid, accountId, '✅ You selected Option A');
    break;

  case 'cancel':
    await sendTextMessage(toJid, accountId, '❌ Cancelled');
    break;

  default:
    await sendTextMessage(toJid, accountId, `Unknown action: ${actionItem.value}`);
}
```

The full example also has a case for `option_b`.